**Q: Genspark revenue after the agent pivot. Numbers?**

Anthropic's Genspark customer story gives two figures. Its summary of results says that Genspark surpassed $250 million in annual recurring revenue (ARR) after pivoting to the Super Agent in early 2025, and its outcome heading reads "From experiment to $250M ARR." The outcome text under that heading says that the Super Agent helped Genspark grow past $200 million in annualized revenue. The Super Agent is the system at the center of Genspark's AI workspace, and it uses Claude to coordinate more than 150 specialized tools in response to a user's request.